**Can grounding and a fixed reply layout go in the same Claude prompt? I'm debugging a helpdesk bot and can't tell where its answers come from.**

They combine well. After the knowledge base entries, require a response format with a slot for the entry used:

```text
<response>
  <kb_entry>Knowledge base entry used</kb_entry>
  <answer>Your response</answer>
</response>
```

Anthropic's IT support example uses exactly this. For a question about reaching internal resources from home, the sample reply put "2: Connect to VPN" in `<kb_entry>`, which is the entry's ID followed by its title. The `<answer>` was assembled from that entry's steps: install GlobalProtect from the software center, enter "vpn.ourcompany.com", and log in with Active Directory credentials.